**One colleague can still do what everyone else lost**

Gareth, an administrator at a sports equipment retailer, removed mail-sending permissions for Claude across the whole company. It worked for every tester except one buyer, for whom Claude still forwards supplier emails.

Tenant-wide permission changes for Claude's Microsoft 365 connector apply to everyone in the organization except people with permissions granted to them individually. A permission granted to one user stays in place after a tenant-wide revoke, which would explain the buyer's case. Gareth can find such grants on the app's User consent tab in Microsoft Entra, and removing them takes Microsoft Graph or PowerShell. If the tenant allows user consent, requiring assignment on both Claude applications ensures that only an administrator can approve their permissions; only assigned people can then use the connector.